**The gate in the `POST /mcp` handler**

The `POST /mcp` handler of Anthropic's example Express server for lazy authentication (TypeScript, `@modelcontextprotocol/sdk`, Streamable HTTP) validates the bearer token, then runs its gate:

```ts
const token = extractBearer(req);
const authed = await isTokenValid(token);

if (!authed && callsProtectedTool(req.body)) {
  res
    .status(401)
    .set("WWW-Authenticate", WWW_AUTHENTICATE)
    .json({
      error: "invalid_token",
      error_description: "Authentication required for this tool",
    });
  return;
}
```

`WWW_AUTHENTICATE` holds the challenge header value. Only after this block does the handler create the `StreamableHTTPServerTransport` and call `transport.handleRequest(req, res, req.body)`. The `return` must come before the SDK, or Claude receives the refusal as a `200` tool result.